The privilege notice at the end of a `/deposition-prep` outline, in the litigation-legal plugin of Anthropic's claude-for-legal repository, is headed "Privileged / work-product material." It says the outline is built from case materials and work product and inherits their protection status. It directs the user to keep the outline in the privileged-materials folder, mark it appropriately, and make any decision to share it with co-counsel, client or experts deliberately, since distribution outside the privilege circle can waive protection.